Access to the Compliance API's Activity Feed (the audit log for an entire organization) cannot be narrowed with a workspace ARN on Claude Platform on AWS. The IAM action that reads the feed is account-scoped, so a workspace ARN has no effect and `Resource: "*"` is the value to use. Attaching a managed policy with the `List*` wildcard also hands out this action, whose name is `ListComplianceActivities`.